Fixture lists for an amateur football league come from a solver that runs for minutes and echoes the notes that club secretaries submit. The developer's shortcut is to paste the finished output into the `system` prompt so that Claude sees it.

Async tools on the Claude Messages API give the output a proper place. The application answers the solver call right away with a `tool_result` whose `status` is `"running"`, declares the wait tool in `tools`, and later sends a second `tool_result` for the same call. No beta header is needed. Tool output belongs inside `tool_result` blocks rather than `system` prompts or plain user `text` blocks. All of it counts as untrusted: first results, late results and the output of every other tool while a call is running. Handling it this way lowers the prompt injection risk, but some risk remains.